Finding the model that answered a streamed Claude API request takes one variable and two update rules when the server-side fallback beta, which retries refusals on another model, is active. The variable is first filled when the message begins and is overwritten at every handover. The starting value is `event.message.model` on `message_start`, and each new value is the `to.model` field of a `fallback` block opened by `content_block_start`. This Python SDK loop reads events from `stream`:

```python
model = None
for event in stream:
    if event.type == "message_start":
        model = event.message.model
    elif event.type == "content_block_start" and event.content_block.type == "fallback":
        model = event.content_block.to.model
```